**Oops: my cleanup job archived the wrong memory store. What state is it in now, and can I flip it back?**

You can't flip it back. Archiving a Claude Managed Agents memory store (beta) goes in one direction, and there is no unarchive operation. Once this Python call has run on `store`:

```python
client.beta.memory_stores.archive(store.id)
```

three things are true. The store is read-only. New sessions can't attach it. It also drops out of store listings unless you set `include_archived` to `true`:

```python
for memory_store in client.beta.memory_stores.list(include_archived=True):
    print(memory_store.id, memory_store.name, memory_store.archived_at)
```

Archiving differs from deletion, which permanently removes the store with its memories and versions. Future sessions that need writable memory will have to attach a different store.